**My teammate asked Claude Tag for a chart and it's counted wrong. She's out today. Do we have to wait for her, since she made the request?**

There's no need to wait. Corrections aren't limited to the person who first asked: anyone on the team can reply in the thread where Claude Tag posted the chart and say what should change. Claude takes that correction and redraws the chart from it. Write your reply in that same thread, describe how the metric ought to be counted, and Claude redraws the chart accordingly.